**Add what the agent lacks, omit what it knows**

Explanations of HTTP, of database migrations or of the PDF format repeat general knowledge that an agent already has. The gaps lie elsewhere: which tools or APIs to pick, which edge cases are easy to overlook, how procedures run in a given domain, and which conventions a project follows. Filling those gaps, and skipping the general background, is the job of an Agent Skill.